**What fields describe each file in the Claude API's file list?**

*I'm writing a type for the items returned by `GET /v1/files` and want to get the schema right, including what's optional.*

Each item in the List Files `data` array is a FileMetadata object. These fields are always part of it:

- `type`: always `"file"`
- `id`: the file's identifier
- `created_at`: creation time as an RFC 3339 datetime string
- `filename`: the name the file had when uploaded, 1 to 500 characters
- `mime_type`: 1 to 255 characters
- `size_bytes`: size in bytes, never below 0

Two more are optional: `downloadable`, a boolean, and `expires_at`, a datetime string or null.

```json
{
  "id": "file_011CNha8iCJcU1wXNR6q4V8w",
  "created_at": "2025-04-15T18:37:24.100435Z",
  "filename": "document.pdf",
  "mime_type": "application/pdf",
  "size_bytes": 102400,
  "type": "file",
  "downloadable": false,
  "expires_at": "2025-05-15T18:37:24.100435Z"
}
```